**Q: What is CodeRabbit, and what does it have to do with Claude?**

CodeRabbit is an AI-powered code review platform, and it uses Claude, Anthropic's AI model, through the Claude Platform. Claude analyzes the code that development teams write and provides feedback on it, with the aim of helping those teams ship higher quality code faster while keeping rigorous standards. Anthropic's customer case study on CodeRabbit gives the company's mission as accelerating software development by automating code review processes. The organizations CodeRabbit sets out to serve span a wide range, from open-source projects at one end to Fortune 500 enterprises at the other.